Four product teams at an elevator-maintenance company each have their own Claude Console workspace, and each wants three private routes from Claude agents to internal MCP servers. The lead assumes that separate workspaces mean separate allowances.

These routes are MCP tunnels, in research preview on Claude Platform, and the limit is counted per organization: up to 10 active tunnels. Twelve would exceed it, however they are spread across workspaces, so the plan has to shrink by at least two.

Ownership works at a different level. Each tunnel is workspace-scoped and belongs to the workspace selected in the Console when it is created. Before clicking **New tunnel** on the **MCP tunnels** page, the admin chooses the right team's workspace in the workspace picker in the sidebar.